`typescript-lsp@claude-plugins-official` is the TypeScript code intelligence plugin for Claude Code, which connects Claude to a language server for definitions, references, and type errors. In a terminal, run `claude` to start Claude Code and then enter this command at its prompt:

```shell
/plugin install typescript-lsp@claude-plugins-official
```

The terminal is not the only route, since the VS Code extension and the desktop app can install code intelligence plugins too. The plugin depends on the TypeScript language server binary being on your machine.